# How to plan Security posture reporting with the Compliance API

These steps prepare a report built on the claude.ai Security posture page, which compares an organization's Claude settings with Anthropic's recommended security controls.

1. **See what you already collect.** The Compliance API lets security tools read both recorded changes and current results. If your security information and event management (SIEM) system takes in the full Activity Feed, it already holds the changes.

2. **Key rows on the control identifier.** Security posture gives a result to each control on its list, a control being one recommended setting or practice such as single sign-on. Each has a display name and an identifier. Because the identifier does not vary between organizations, it lines up rows across them.

3. **Learn the control vocabulary.** A control is automatic, manual, or information-only. It can have a present setting, `current_value`, and a recommended one, `desired_state`.

4. **Treat attestations as human statements.** An attestation records how a person says the organization stands on a control, and it is not a check outcome. Most controls can carry one, automatic controls included, regardless of what their check found. The values are `completed` (in place), `accepted_risk` (not in place, risk accepted), and `control_failed` (not in place).

5. **Allow for a missing end date.** A saved attestation receives an end date 90 days later, unless the person saved it without one.

6. **Do not expect comments.** The page stores the answer to a question asked during attesting as a comment of up to 2,000 characters, and the answer is sometimes mandatory. The endpoint for current results leaves comments out. Activity Feed activities neither contain a comment nor reveal that one was written.